**`mcp_server_name` and `mcp_servers` on a researcher agent (Python)**

`mcp_servers` names the MCP servers of one agent in Claude Managed Agents (beta), and an `mcp_toolset` tool points to one of them with `mcp_server_name`. Placing both on a subagent alone confines the server to that subagent:

```python
research_agent = client.beta.agents.create(
    name="researcher",
    model="claude-haiku-5-5",
    mcp_servers=[
        {"type": "url", "name": "github", "url": "https://api.githubcopilot.com/mcp/"},
    ],
    tools=[{"type": "mcp_toolset", "mcp_server_name": "github"}],
)
```

A lead agent that delegates to this researcher without declaring `github` has no access to the server. The vault passed to the session provides the GitHub credential to the researcher's thread.